# How to publish a React design system with `/design-sync`

`/design-sync` is the Claude Code command that takes the components from a React design system's repository and publishes them to claude.ai as a Design System artifact. Designs can then use the components you actually ship.

1. **Open Claude Code in the design system's repository** and run the command. You may add a hint, such as the system's name:

   ```text
   /design-sync Acme DS
   ```

2. **Confirm the name.** Claude asks for this when the repository has no earlier sync, then creates a new artifact and gives you the link. Expect a long first run on a large repository, up to a few hours, because Claude verifies each component.

3. **Share the artifact when you are ready.** It starts out private to you.

4. **Commit `.design-sync/artifact.json`.** Claude writes the artifact's link into this file. Once it is committed, later syncs by you or your teammates update that same artifact.

5. **Grant edit access to teammates who will sync.** On Team and Enterprise plans, make them editors of the artifact. The committed file tells their sync where to go, and editor access is what allows it to publish there.

6. **Make later changes in code.** After a sync, the artifact's page is read-only, so a component cannot be adjusted from the page. Edit the component in the repository and run `/design-sync` again to publish the update.

The repository therefore remains the place where the design system changes, and the artifact on claude.ai reflects whatever was synced last.